**Stop: keeping interrupted Code sessions from resuming**

Stop was the control to press before quitting Claude Desktop if a Code session should not pick up again by itself. Version 19.39161.1 (2026-12-17) changed how third-party (3P) deployments handled Code sessions that a quit or an update interrupted: they continued at the next launch without anyone opening them, as tasks also did. As a result, work could run on the organization's model provider with nobody at the computer.